**PUT, PATCH and DELETE compared in the Zoom Rooms API**

The Zoom Rooms reference `rooms.md`, part of the rest-api skill in the Zoom plugin of anthropics/knowledge-work-plugins, shows that write operations do not all use the same HTTP method. The comparison below covers several location, device and tag resources. Paths are relative to `https://api.zoom.us/v2`, and the code-style names are operation IDs.

| Resource | Read | Write |
|---|---|---|
| Location structure, `/rooms/locations/structure` | `GET`, `getZRLocationStructure` | `PUT`, `updateZoomRoomsLocationStructure` |
| Location settings, `/rooms/locations/{locationId}/settings` | `GET`, `getZRLocationSettings` | `PATCH`, `updateZRLocationSettings` |

Structure and settings both pair a `GET` with an update, yet the structure is updated with `PUT` and a location's settings are updated with `PATCH`.

`PUT` also appears among the device operations: `PUT /rooms/{roomId}/devices/{deviceId}/app_version` changes the Zoom Rooms app version and has the operation ID `changeZoomRoomsAppVersion`. `PATCH` also appears among the tag operations: `PATCH /rooms/tags/{tagId}` edits a tag as `editZoomRoomTag`.

Deletion uses `DELETE` on the path of the item being removed. A tag is deleted with `DELETE /rooms/tags/{tagId}` (`deleteZoomRoomTag`), the same path used for editing it. A Zoom Room user device is deleted with `DELETE /rooms/{roomId}/devices/{deviceId}` (`deleteDevice`), which is the app version path without its `/app_version` suffix.

The methods and paths in `rooms.md` are generated from the official Zoom API Hub `paths` object, and exact scopes should be confirmed on each operation's API Hub page.